**Tabletop exercise: losing EFS storage in one region on Google Cloud**

Enterprise Frontier Safeguards (EFS), in beta (Google Cloud calls it Preview), stores retained prompts and responses in a Cloud Storage bucket owned by the platform, the company that serves Claude to its own end customers. This drill is for a platform on Claude Models on Google Cloud (Google managed) that saved a bucket and its own optional encryption key for both `us` and `eu`.

*Scenario one: at 09:00 someone removes access to the `us` bucket.*

Who is affected? Every end customer whose requests use that bucket, because a project has one bucket and one key per region and all its end customers share them. Nobody else is affected.

What does the responder do? Restore access and tell the Anthropic account team right away.

Which clocks are running? The grace period lasts up to 24 hours, after which those end customers' requests to the models that EFS covers are refused. A second limit concerns data: records that can't be written within 72 hours are lost.

*Scenario two: at 09:00 someone disables the `us` key.*

The same rule sets the affected group: everyone who uses that key, and no one beyond them. One key can serve several regions, so the responder checks which regions this key was saved for. The timing is much tighter. Within about an hour, requests from those end customers can be refused, and the refusals can reach any Claude model, not only the ones EFS covers. They last until the key works again.

*Debrief question:* could the team have restored the key before roughly 10:00, and who would have contacted the account team in scenario one?